**I'm fairly new to Anthropic's Terraform provider and I'm poking at `anthropic_beta_claude_tag_slack_workspace`. I assumed the parent channel entry under `sources.reply_mode` would use some field like a "parent ID" with its own prefix, different from the regular channel entry. Is that how it works?**

No, both entries use the same field name and the same prefix. On this resource, which models a connected Slack workspace, `sources.reply_mode.slack_channel` has a read-only String called `slack_channel_id` that holds the channel's identifier. `sources.reply_mode.slack_parent_channel` also has a read-only String called `slack_channel_id`, and there it holds the parent channel's identifier. In either place the value starts with `slch_`. The enclosing block, `slack_channel` or `slack_parent_channel`, tells you which channel the identifier refers to.